**`.with_raw_response` on the async Python client**

`.with_raw_response` changed for users of the async client in Anthropic Python SDK v1.0, released August 20, 2026. A result obtained through it had to be parsed with an awaited call, where `response` is that result:

```python
await response.parse()
```

The requirement was reported for the async client specifically, so asynchronous code that read raw responses was the code to update when upgrading.